An infrastructure engineer, Farid, already runs a small web service that provisions checkouts. Writing a shell wrapper for it seems wasteful, and he wants Claude Code to call the service directly whenever it needs an isolated working copy.

A WorktreeCreate hook of `type: "http"` suits this. Claude Code sends the event's JSON, including the worktree's `name`, as a POST request body. The service creates the directory and reports where it is in the response body:

```json
{
  "hookSpecificOutput": {
    "hookEventName": "WorktreeCreate",
    "worktreePath": "/absolute/path"
  }
}
```

The `worktreePath` field, nested under `hookSpecificOutput`, does the job that the last stdout line does for a command hook. Claude Code uses that path as the working directory for the isolated session. Should the hook fail or give no path, worktree creation ends with an error.